Enterprise Frontier Safeguards (EFS) for your customers, in beta, has separate setup routes on two platforms. Amazon Bedrock has its own guide, Offer Enterprise Frontier Safeguards on Amazon Bedrock, which covers both applying for EFS and setting it up. Claude Models on Google Cloud (Google managed) has the Google Cloud setup steps for platforms, and a company on that platform follows them in place of the standard setup steps.